A front-end designer named Mateo pastes two screenshots into Claude Code and writes awkward sentences such as "the first picture, not the second one". He also saves each screenshot to disk by hand whenever he wants it copied into the project's assets folder.

Claude Code 2.1.83 (March 25, 2026) addressed both chores. Pasted images began to insert an `[Image #N]` chip, a numbered placeholder, at the cursor, so they could be referenced positionally in the prompt. The release also let Claude reference the on-disk path of clipboard-pasted images for file operations.

Mateo pastes each image at the point in the sentence where it belongs:

```text
Make the header in [Image #1] match the spacing in [Image #2], then copy the second image into assets/.
```